**The motivation for SEP-3415**

SEP-3415 (created 2026-10-05) defines the Events extension to close a gap in the Model Context Protocol (MCP). MCP is request-driven: a user or a model asks, and a server answers. Agents increasingly need to act when nobody is asking, for example on a new email, a push to a repository or a production incident. Without Events, a client learns of server-side changes only by polling or by holding a connection open. A server also has no standard way to state what can be watched, with which parameters, and what will be delivered.